**Can I pull the session's state straight out of the idle webhook from Managed Agents and skip the extra API call?**

No, the state isn't in there. Claude Managed Agents webhook payloads are thin, carrying an event type and IDs. For a session that has idled, meaning the agent awaits input or has paused at its budget, the body looks like this:

```json
{
  "type": "event",
  "id": "whe_9d5c1f7e...",
  "created_at": "2026-03-18T14:05:22Z",
  "data": {
    "type": "session.status_idled",
    "id": "session_01XYZ...",
    "session_id": "session_01XYZ...",
    "organization_id": "8a3d2f1e-...",
    "workspace_id": "c7b0e4d9-..."
  }
}
```

To learn the current state, fetch the session using `data.session_id`; in the Python SDK that is `client.beta.sessions.retrieve(data.session_id)`. The `data.id` field appears in the payload but is deprecated, so don't build on it.